T-Mobile serves more than 140 million customers, according to the article that Anthropic published about the company on December 17, 2026. That article described three efforts under way at T-Mobile at the time: the company was modernizing its technology, bringing more of its engineering in-house, and asking Claude to help its teams design, build, test, and improve software.